A freight broker runs GitHub Enterprise on port 8443. Claude edits code there from Slack, yet the broker's admin page, which reads Claude's repository lists through the API, shows none of those repositories.

Get Bundle Repositories in the Claude Tag API (beta, for Claude Enterprise organizations only) doesn't report everything that a Bundle, the unit granting Claude access in Slack, holds. Four kinds of access are left out. Two can be write access: a personal account's repositories, and anything reached through a GitHub Enterprise host that uses a port other than 443 or is set up twice. The broker's host falls in that group. The other two can come back, working and listed again: a GitHub organization that was disconnected, and a repository that the GitHub App stopped reaching. The admin page shouldn't present its lists as complete.